# Design note: a completion check for tasks in Claude Code

**Purpose.** Tasks should stay open until the project's tests pass. We use a command hook, a Bash script fed the event JSON on stdin, on Claude Code's `TaskCompleted` event.

**Chosen design.** The script pulls the task title with `jq`, runs the suite, and names the task in its failure message:

```bash
#!/bin/bash
INPUT=$(cat)
TASK_SUBJECT=$(echo "$INPUT" | jq -r '.task_subject')

if ! npm test 2>&1; then
  echo "Tests not passing. Fix failing tests before completing: $TASK_SUBJECT" >&2
  exit 2
fi

exit 0
```

A failing `npm test` leads to `exit 2`, which stops the task from being marked as completed and sends the stderr line to the model. A passing run ends at `exit 0`.

**Alternative considered.** A `TaskCompleted` hook may return a JSON decision:

```json
{
  "decision": "block",
  "reason": "Tests not passing. Fix failing tests before completing."
}
```

With this output the task remains open, the `reason` string goes to Claude, and Claude continues working. It would meet the requirement too. We kept the exit code because a shell script already has stderr and `exit` at hand.

**Input we depend on.** Only `task_subject`, the task's title.

**Input we avoid.** An earlier idea was to put `team_name` in the message. That optional field holds a session-derived team name, `session-a1b2c3d4` for example. It is deprecated for `TaskCompleted` and `TaskCreated` hooks alike and is due for removal in a future release, so the script does not read it.